The `aws-external-anthropic:ListComplianceActivities` action permits an IAM principal to read the Compliance API Activity Feed on Claude Platform on AWS. That feed, served at `/v1/compliance/activities`, holds the `anthropic_access` events that Access Transparency creates when someone at Anthropic views covered data. The action matters because requests on this platform are signed with AWS credentials instead of carrying a Compliance API key. Turning on the Compliance API requires a different action, `aws-external-anthropic:UpdateComplianceSettings`.